A scientist can move from a new idea to a full project plan in nine steps: generate the idea, evaluate feasibility, define success metrics, determine flexibility, plan execution and evaluation, prepare for failure modes, gather pivot strategies, synthesize a coherent plan, and orchestrate the whole workflow. The order need not be rigid, since a flexibility principle allows independent, sequential or iterative use. These steps are Skills 1 through 9 of scientific-problem-selection, a skill in the Bio-Research plugin of Anthropic's knowledge-work-plugins repository.